With an AWS account signed up and programmatic access set up, a developer has what calling Claude through Amazon Bedrock assumes. The calls are slightly different from direct Claude API calls, and there is a choice of library for making them. Anthropic's own client SDKs include Bedrock support. A Python developer who would rather use an AWS SDK without Anthropic's client can install version `1.28.59` or newer of `boto3`.

```bash
pip install "boto3>=1.28.59"
```